**Did my web fetch silently fail?**

*I got a `server_tool_use` block for `web_fetch`, a `tool_use` block for my shell tool, and no fetched content anywhere. I log that as a failure and drop `web_fetch` from the retry. Reasonable?*

No on both counts. In a Claude API response, a `server_tool_use` block without a matching result block is unfinished, and its result arrives in a later response. The API held the fetch back so that your client tool could run first.

Run your shell tool, then send a user message containing only the client `tool_result` blocks, one per `tool_use` block. Keep the `tools` array identical. Removing `web_fetch` makes the resume request fail with a 400 whose message ends ``but no `web_fetch` tool was provided``.